**Writing to a linked file or folder**

Suppose a project's `CLAUDE.md` is a symlink to `AGENTS.md`. Claude Code won't write at the link's location and directs Claude to the target with `it is a symbolic link. Write to the link's target path instead`. A symlinked `.mcp.json` is blocked on the same grounds, with the text `Refusing to write through symlink: <path>. Resolve the symlink and pass the real target path explicitly.` When the containing directory is the link, as with a `.claude/` folder pointing to another location, the refusal is `Refusing to write into symlinked directory: <path>`.